**We already have an EDR sensor on every laptop, so I figured it sees whatever code Claude Cowork runs. Is that right?**

No. Claude Cowork runs code in a virtual machine on the user's computer, and the computer's own endpoint detection and response (EDR) sensor can't see into that virtual machine. The code runs on the same laptop, but in a place that the laptop's sensor has no view of. Anthropic's EDR sensor beta for Claude Cowork, announced on November 2, 2026, addresses this by letting your organization's EDR sensor run inside the virtual machine itself. From there the sensor can detect activity where Cowork's code executes and report it to your security team's existing tools.